Each time a property management app redeploys, its setup code creates fresh Claude API records for every client company and starts sending the new IDs right away. Some of those clients are served with zero data retention (ZDR).

Those records are user profiles, and on Claude Platform an end customer's user profile shouldn't change. The app should keep each client's `uprof_` ID and reuse it for that client only. When a replacement is unavoidable, two rules apply. Don't replace the profile more than once in any 30-day period, and mark the new profile as ZDR-eligible before sending its ID on requests.

Marking is an update through `POST /v1/user_profiles/{id}` that sets `efs_edc_20261119` in `policy_attestations`, with `platform-efs-attestation-2026-11-05` in the `anthropic-beta` header and no beta whose name starts with `user-profiles-`. The order is to create the profile, mark it, and then switch the ID.